`anthropic_beta_bedrock_agent` is archived permanently, not deleted, when `terraform destroy` removes it through the Anthropic Terraform provider on Claude Managed Agents on Amazon Bedrock. The two memory types end differently: the command deletes an `anthropic_beta_bedrock_memory_store` and an `anthropic_beta_bedrock_memory`. Agents and memory stores on this platform have deletion protection, the `deletion_protection` argument, which makes the provider stop with an error instead of destroying or replacing the resource while it is on.